**Q: We already run an OpenID Connect identity provider. Can our back end use its tokens when talking to Anthropic's auth server, or do we need to switch vendors?**

Keep the one you have. For Claude Platform OAuth (beta), your back end can authenticate its requests to `auth.claude.com` with a token from your own identity provider, through Workload Identity Federation. Any OpenID Connect issuer works, and Anthropic has guides for common identity providers.

If you plan to offer Linked billing, where customers pay for Claude usage through their own Claude organization, an identity provider that issues tokens to your back end is required along with your OAuth app. Endpoints and parameters can change during the beta.